To cap runaway jobs, a genealogy-research service has a watchdog that force-kills any agent container older than an hour. Findings from the final moments of those long jobs never show up in the family's saved files.

The kill is the cause. In Claude Managed Agents (beta) self-hosted sandboxes, those files are a memory store, and `EnvironmentWorker` uploads local changes before the sandbox exits. A killed worker runs no teardown at all, so unsynced edits are lost.

The watchdog should send SIGTERM, and the container's entrypoint must convert that signal into worker cancellation, since the worker installs no handlers of its own: cancel the task in Python, abort the `signal` in TypeScript, or cancel the context in Go. A cancelled worker skips the final sync but still uploads changed files and removes the store directories. Allow at least 30 seconds before any hard kill.